`anthropic_beta_plugin_marketplace` is a data source in the Anthropic Terraform provider, which is in public beta and installs from the Terraform Registry at the source address `anthropics/anthropic`. The data source reads a single plugin marketplace. It has exactly one required argument, `marketplace_id`, a string holding the marketplace's ID, which is prefixed `marketplace_`.

```hcl
data "anthropic_beta_plugin_marketplace" "example" {
  marketplace_id = "marketplace_..."
}
```

Because the provider is beta pre-release software, Anthropic warns that breaking changes may require updates to a configuration.